**Speaking to Claude Code instead of typing**

To give Claude Code spoken requests and hear spoken answers in the Claude Desktop app, look in the Code tab's prompt box for an icon of five upright bars that peak in the center. That icon is the **Talk to Claude** button, and if it is showing, one click opens a voice call whose requests are passed along to the session. Keep the screen in view, because any permission prompt or plan approval still needs an on-screen answer. The call finishes when you press **End call**. This feature is in public beta on the Pro, Max, Ultra, and Team plans.